The team behind an HR onboarding assistant switched their agent to wait for a coordinator's nod before creating accounts. Sessions opened from the web app now pause properly, but brand-new sessions launched by a nightly job do not.

The place to look is the code that starts those sessions. With Claude Managed Agents on Amazon Bedrock (beta), an agent update, such as a switch to the `always_ask` permission policy that holds each call for approval, doesn't reach two kinds of new session: those that name an older agent version, and those that override the agent's tools.

The developer checks each path that creates sessions. If the nightly job names an older version, it needs to use the updated one. If it overrides the tools, `{"type": "always_ask"}` has to be set in the override too, because the override replaces the agent's tools.